**Q: Our parent organization's cost report from `GET /v1/organizations/analytics/cost` is missing one child organization, and that child gets a 400 when it calls the endpoint itself. Why?**

Check whether that child organization has HIPAA readiness enabled. The Claude API's beta Get Cost By Dimension endpoint is not available to organizations with that setting, and their requests return a 400 error.

The restriction also shapes parent-level reports. When a parent organization reports across its child organizations, the children with HIPAA readiness enabled are left out of the results. If the parent has child organizations and every one of them has HIPAA readiness enabled, the parent's request returns a 400 error as well.